The Docker host behind a local-theater ticketing tool holds volumes from several projects. Its maintainer is restoring a database backup of self-hosted Claude Managed Agents on Docker Compose and needs only the ones that store session files.

A label filter picks them out:

```bash
docker volume ls --filter label=cma-server.workspace=true
```

Each result is a session's `/workspace` volume, named `<project>-ws-<session-id>`, so the name shows which session it belongs to. To see when a volume was created, inspect it:

```bash
docker volume inspect <name>
```

The date helps because a restore endangers the files of sessions created since the backup. Starting the sandboxes later deletes those files permanently, even with idle cleanup off, so the maintainer saves the ones worth keeping to a `.tar` file per session first.